A `PARTIAL view` notice is what Claude Code's Read tool attaches when a whole-file read goes over the default token limit. Claude gets the first page of the file, and the notice says how much was received and how to read more with the `offset` and `limit` parameters. Two other cases return an error instead: a whole file over 256 KB, and an `offset` or `limit` read that exceeds the token limit. That error tells Claude to read a portion with `offset` and `limit`, or to search for specific content with the Grep tool.